**`build_options()` with every toggle off**

`build_options()` is the function in `agent.py` of the agent-sdk-workshop guided demo that produces the agent's Python Claude Agent SDK configuration. When all three toggles in `config.py` are `False`, which is Stage 0, it returns:

```python
ClaudeAgentOptions(
    model="claude-sonnet-4-6",
    system_prompt=BASE_SYSTEM_PROMPT,
    mcp_servers={},
    allowed_tools=[],
    agents=None,
    hooks=None,
    permission_mode="bypassPermissions",
)
```

The result is a model and a system prompt. The tool servers and allowed tools are empty, and no sub-agents or hooks are set.